**Checking whether polls are available in an embedded Zoom webinar**

An app that embeds a Zoom webinar in a web page can find out whether polling is available before it works with polls. Two steps are involved: obtain a polling client from the Meeting Web SDK `client`, then query it. The partner-built Zoom plugin in the anthropics/knowledge-work-plugins repository names the methods in its Meeting SDK webinars reference. The availability check is `isPollingEnabled()`, and the object it belongs to comes from `client.getPollingClient()`.

```javascript
// Get polling client
const pollingClient = client.getPollingClient();

// Check if polling available
const isAvailable = pollingClient.isPollingEnabled();
```